In Claude Managed Agents, the pair `stop_reason.type` and `stop_details.type` tells your code whether a safety classifier declined a turn. Test both, and count the turn as refused when either one holds `refusal`. The values matter when a `session.status_idle` event arrives, since that event reports the refusal. Because `stop_details` is `null` on any turn that wasn't refused, guard against a missing object before reading its `type`. This Python function takes the two fields as parsed JSON:

```python
def turn_was_refused(stop_reason, stop_details):
    if stop_reason["type"] == "refusal":
        return True
    return stop_details is not None and stop_details["type"] == "refusal"
```